**Numeric memory permissions flip silently**

A tutoring platform gives its agents a shared memory store of lesson notes. Its client sets the permission level with a number, a shortcut that a developer chose on self-hosted Claude Managed Agents 0.16.0. After an upgrade to 0.20.0, agents meant only to read the notes could write to them, and nothing in the responses showed a problem.

Releases after 0.16.0 exchange the meanings of the numbers accepted for a memory store's `access`. A client that still sends a number receives the opposite permission, and the request succeeds without an error. The swap works both ways, so an agent intended to write ends up read-only.

The remedy is to stop using numbers. The client should send the named value `read_only` or `read_write`, and the developers should check every place that sets `access`.